**A bundle's "Where it applies" for shared or external channels**

In Claude Tag, a bundle's **Where it applies** setting lists the places in Slack where the bundle's credentials can be used. For a shared or external Slack channel, an admin should place the narrowed credential in a bundle of its own and add only that one channel under **Where it applies**. The credential is then unavailable in every other channel. Adding bundles requires the **Owner** role or the **Claude Tag Admin** permission in the Claude organization.